Before an investment committee meeting, Helen reads a junior colleague's summary of an office building purchase. One rent number looks high, and she wants to see where it was taken from without paging through every document in the deal file.

For a review done with CREparser Deal Review, a connector that can be added to Claude, the Claude marketplace listing makes a direct claim on this point: "Every figure links to the highlighted passage or spreadsheet cells it came from." Helen would follow the link attached to the rent figure. A number drawn from the text of a lease or loan agreement leads to the highlighted passage, and a number drawn from a spreadsheet leads to its cells. This linking is what the listing's description of "cited reviews" refers to.